**`recalc.py` gave me `success` but also a `not_computed` list. Meaning?**

In Anthropic's xlsx skill (anthropics/skills), `not_computed` names formulas that LibreOffice cannot evaluate, and it can appear even when the status is `success`. Two things put a formula there: a function LibreOffice lacks, such as `_xlfn.XLOOKUP` or `_xlfn.LET`, or a link to another workbook, such as `='[1]Returns Analysis'!$B$2`. Those cells keep whatever value they held. After an openpyxl save, that is nothing until Excel opens the file. The skill says to keep the formulas and, if their numbers are needed sooner, to read the original file with `data_only=True`.